Prompt tokens served from the cache dropped from 95% to 85% when Anthropic added either context editing or the prune to a lengthy Claude Sonnet 5 triage agent on August 19, 2026. The prune's share split by position: 81% on most requests, 89% on the one opening each stretch after a task boundary. Context editing reached its figure while clearing 40,000 tokens or more beyond a 50,000-token prompt, three latest tool uses retained, and compaction was triggered at 80,000 input tokens. These settings exceed those of the 20-issue job and belong to its long variant.